**Filtering events on `agent_name == "anthropic.advisor"` gives me the thread starting and stopping, but never the advice itself. What am I missing?**

The delivery event puts the name in a different field. In Claude Managed Agents (beta), each time the primary thread consults its advisor model, the platform spawns a thread named `anthropic.advisor`, and that thread terminates itself when it's done. Its lifecycle events, such as `session.thread_created` and `session.thread_status_terminated`, carry the name in `agent_name`, which is why your filter catches them.

The advice reaches the primary thread as an `agent.thread_message_received` event, and there the name is in `from_agent_name`. Match both fields. With a redacted advisor such as Claude Opus 5.6, the content of that event is `[{"type": "redacted"}]` for your client.